Running the Claude Managed Agents session tool runner without an idle timeout takes one option in the Go SDK. A zero `time.Duration`, wrapped with `anthropic.Ptr`, switches the timeout off for the runner created by `client.Beta.Sessions.Events.NewToolRunner`, which executes allowed custom tool calls. The value belongs in the `MaxIdle` field of `anthropic.SessionToolRunnerOptions`, next to the tool list.

```go
opts := anthropic.SessionToolRunnerOptions{
    Tools:   []anthropic.BetaTool{runTests},
    MaxIdle: anthropic.Ptr(time.Duration(0)),
}
```